Devon manages the office at a landscaping firm and asks why three small fields on a new hire's payroll entry need the owner's confirmation when the season is busy. The gotchas file of the hiring-screener skill in Anthropic's small-business plugin answers this directly. It says that pay rate, classification and start date have legal and tax consequences. Classification here covers questions such as employee versus contractor and exempt versus non-exempt.

The file also describes how the error tends to surface: "A misclassification found six months later is expensive, and nobody remembers who typed it." For that reason the skill lists auto-creating the payroll record as a failure mode. It tells Claude to show the exact values, confirm each with the owner, and hand off only afterward.